**Q: I'm reviewing a draft from the initiating-coverage skill. What should I find under Growth Drivers and Valuation Methodology?**

Task 5 (Report Assembly) of the initiating-coverage skill, in Anthropic's anthropics/financial-services repository, allots 800-1,200 words to each. Growth Drivers should cover 3-5 key drivers with quantified opportunities, give a timeline and milestones, and cite evidence from the financial model. Valuation Methodology should explain the DCF (discounted cash flow) analysis with its assumptions and give the rationale for the comparables. It covers precedent transactions only if applicable. It then addresses reconciliation and weighting, and the derivation of the price target.